"Backend Automation with Server-to-Server OAuth", a guide in the partner-built Zoom plugin for Claude, lists two required skills. The first is **oauth**, marked as primary, which handles Server-to-Server (S2S) OAuth token management and token caching. The second is **zoom-rest-api**, which covers account management and reporting endpoints. Among the skills used, the guide also names **webhooks**, for real-time event notifications, although webhooks is not one of the two required skills.